**Seeing plugin edits in Claude Code without bumping the version**

While developing a plugin, you may want each new Claude Code session to pick up the files exactly as they stand, with no need to touch the version string. That behavior comes from adding the marketplace from a local path and listing the plugin there by relative path. Claude Code then reads whatever is in the source directory when a session starts, regardless of what the version says. This arrangement is called loading in place.